**Q: I turned on `stream: true` for the Claude tool runner in TypeScript and looped over it, expecting events. What I get looks like stream objects. What am I missing?**

You need a second loop. The beta tool runner, which runs your tools and repeats requests to Claude, yields one `BetaMessageStream` per turn when streaming, and the events live inside each stream. Use `for await` at both levels, then await `finalMessage()` for the turn's accumulated message:

```typescript
for await (const messageStream of runner) {
  for await (const event of messageStream) {
    console.log("event:", event);
  }
  console.log("message:", await messageStream.finalMessage());
}

console.log(await runner);
```

Here `runner` comes from `client.beta.messages.toolRunner({ ..., stream: true })`. The closing line awaits the runner itself after both loops end.